**Sequence: From Pain Points to Playbook in the Commercial-Legal Setup**

The cold-start-interview skill sets up the commercial-legal plugin from Anthropic's claude-for-legal repository. These are several of the stages a user passes through at the end of Part 1 and during Part 2.

**End of Part 1 (the team).** The skill closes its questions about the team by asking what hurts right now. It wants to know what lands on the user's desk that makes them groan, and whether the bottleneck sits in review time, negotiation cycles or chasing approvals.

**The offer to build a playbook.** Part 2 takes about 3-4 minutes and can be skipped. A playbook is the team's set of standard positions and fallbacks. With one, the review skills (vendor-agreement-review, NDA triage, SaaS MSA review) work from the team's own stance. Without one, they use defaults and tell the user when they reach a position that has not been set.

**The document check.** Before any playbook questions, the skill asks for an existing negotiation playbook, contract standards document or fallback positions memo. A team- or department-level version is preferred as the baseline, and personal overrides are asked about separately. If a document arrives, the skill has Claude extract its positions and ask only about gaps.

**The last questions.** Where no playbook exists, the question list ends with term and termination (notice for termination for convenience, the longest auto-renewal notice-to-cancel accepted, termination fees), governing law (preferred, acceptable, never), and "the one thing" that would make the user refuse to sign.

**After setup.** The captured positions feed /review and /review-proposals. Review skills diff contracts against them, and the playbook-monitor surfaces proposals when practice drifts from the stated position.